**Shrinking history in the Anthropic SDK tool runner: what are my choices?**

The beta tool runner supports two kinds of compaction, meaning that the conversation gets shortened.

- **At a token threshold.** The Claude API summarizes the conversation once it reaches a threshold that you can set. This uses a `compact_20260112` entry in the `edits` array of `context_management`, plus the `compact-2026-01-12` beta.
- **On demand.** You pick the moment by calling a helper, `compact_before_next_turn()` in Python, and the runner compacts ahead of its next turn. The call needs a beta header.

Settle on one kind for each runner. As long as `context_management` contains a `compact_20260112` entry, that runner can't compact on demand.